**Launching `client.rb`, the Ruby MCP tutorial client**

`client.rb` is the Ruby chatbot client built in the Model Context Protocol (MCP) tutorial "Build an MCP client". It takes one argument on the command line: the path to the MCP server script that it should connect to. For someone continuing from the Ruby weather server in the MCP server quickstart, the command might look like this:

```bash
bundle exec ruby client.rb /path/to/weather-server-ruby/weather.rb
```

Run with no argument, the script prints a usage line and exits.